A front-end contractor has been hired to add an automated chat assistant from Zoom to a furniture shop's website, and she wants to know which official pages to read before writing any code. The Zoom partner-built plugin in Anthropic's knowledge-work-plugins GitHub repository answers this in its virtual-agent skill, which keeps a web reference map of four core Zoom Virtual Agent documents:

- Get started: https://developers.zoom.us/docs/virtual-agent/web/get-started/
- Chat embed: https://developers.zoom.us/docs/virtual-agent/web/chat/
- Campaign controls: https://developers.zoom.us/docs/virtual-agent/web/campaigns/
- SDK reference: https://developers.zoom.us/docs/virtual-agent/web/reference/

All four sit under the same path, `developers.zoom.us/docs/virtual-agent/web/`. She can open the get-started page first, move to the chat page for embedding the chat on the site, use the campaigns page for campaign controls, and keep the reference page for details of the SDK. The plugin as a whole aims to route people to the right Zoom references without making them read the entire documentation tree first.